# Postmortem: two 400s in a tutoring app's "advanced mode" switch

**Background.** Our tutoring app runs each lesson as a message thread, the Messages API beta (`message-threads-2026-08-12`) in which a create request stores the conversation briefly and continue requests add only new messages. Lessons run on Claude Sonnet 5.5 with thinking. A new button switches a lesson to advanced mode.

**First failure.** The button changed `thinking` and `tool_choice` on the next continue request. The API answered 400 `thread_fingerprint_mismatch` and named both fields. They are fixed fields, which must hold one value on every request of a thread. The rest of that group is `model`, `mcp_servers` (each server's authorization token excepted), `context_management`, `output_config`, the `skills` in `container`, top-level `cache_control`, and the set of `anthropic-beta` values. The remedy is a new thread: a create request containing the full conversation.

**Second failure.** While adding that create request, we also gave advanced mode its own `system` prompt. A new thread is the correct route for new `system` or `tools` values, yet the request returned a 400. Altering either field invalidates the `thinking` and `redacted_thinking` blocks already in the conversation, and our saved history included them. This applies to Claude Fable 5.2, Claude Mythos 5.2, Claude Fable 5.1, Claude Mythos 5.1, Claude Opus 5.6, Claude Opus 5.5, Claude Sonnet 5.6, Claude Sonnet 5.5 and Claude Haiku 5.5.

**Fix.** When the system prompt changes, the app now filters all blocks of both types out of the history before sending `"thread": {"type": "create"}`.

**Accepted cost.** After the switch, Claude Sonnet 5.5 responds without its earlier reasoning from that lesson.